Picture a 40 MB request sent directly to Anthropic's first-party Claude API. Messages or Token Counting will accept that size, since each allows as much as 128 MB. The beta Agents, Environments, and Sessions endpoints will reject it, because their maximum is 32 MB. Whenever a request goes past the maximum size of the endpoint that receives it, the API answers with HTTP status 413 and the error `request_too_large`.